**Q: Is there a worked example in the Claude Cookbooks of several agents reviewing a pull request together? Where would I find it?**

Yes. The anthropics/claude-cookbooks repository has a standalone recipe called "Unblocking code review with the Claude Agent SDK", and its notebook is at `claude_agent_sdk/pr_review_crew/pr_review_crew.ipynb`. The recipe puts a team of agents on a pull request, and the notebook follows a single pull request through three steps: finding bugs, proving them with failing tests, and patching the proven ones. You can get the project this way:

```
git clone https://github.com/anthropics/claude-cookbooks.git
cd claude-cookbooks/claude_agent_sdk
uv sync
```

As with the other standalone recipes, it lives in its own directory, which carries the notebook and any supporting files.